**`observability_agent` in claude-cookbooks**

`observability_agent` is an example in the `anthropics/claude-cookbooks` repository, located at `claude_agent_sdk/observability_agent`. It has real GitHub integration. Anthropic's `agent-sdk-workshop` recommends it as a good next step after the SRE / Incident Response Agent breakout, which runs on mock data. Its address is https://github.com/anthropics/claude-cookbooks/tree/main/claude_agent_sdk/observability_agent.